**Q: Hi! I'm new to this and working through the Claude Cookbook chatbot that uses MongoDB as its knowledge base. I'd love to see the answer and also the articles behind it. How does the tutorial show both?**

It unpacks two return values and prints them one after the other. The Claude Cookbook's Python tutorial "How to build a RAG system using Claude and MongoDB" (March 6, 2024) uses this code:

```python
response, source_information = handle_user_query(query, collection)
print(f"Response: {response}")
print(f"\\nSource Information: \\n{source_information}")
```

Here `handle_user_query` is the tutorial's own function that searches the MongoDB collection and asks `claude-opus-5-5` for an answer. The first `print` shows that answer after a "Response:" label. The second shows the retrieved articles under a "Source Information:" label.